A seventh-grade teacher is splitting her class into three groups for a short story unit, and she worries that the groups will end up reading different passages and chasing different questions. She asks a colleague which part of the lesson data keeps everyone on common ground.

Her colleague points to the `k12-lesson-differentiation` skill in Anthropic's GitHub repository anthropics/k12-teacher-skills, which adapts a lesson into tiers while keeping core content consistent across them. Under its ELA (English language arts) mapping in `references/ela.md`, the field `shared.anchor_task` in `differentiation.json` holds two things together: the shared text and the essential question. For her unit, that means the story and the question the lesson is built around.

A similar name appears in the skill's templates. `anchor_activity` is the key behind the "If you finish early" block printed on all three student materials, while `shared.anchor_task` carries the text and essential question.